A server that offers many Agent Skills over MCP can group them in a hierarchy of its own choosing, whether by team, domain, version or some other axis. It does this by placing extra path segments ahead of the skill's name, so a skill named `refunds` can live at `skill://acme/billing/refunds/SKILL.md`, grouped under `acme/billing`. Leaving those segments out is equally valid, which `skill://git-workflow/SKILL.md` shows. The MCP Skills Extension, SEP-2640 (created 2026-04-23), calls the leading segments a server-chosen organizational prefix.